The overview page of a competitive intelligence dashboard created by Claude summarizes all tracked competitors at a glance. It can have three parts. Competitor cards show each rival's win rate, trend direction, average deal size and sales cycle. Pattern detection highlights key patterns together with frequency data. Comparative metrics set the team's win rate against each competitor side by side; in one sample dashboard these were 72% vs DataGuard, 81% vs BackupPro and 68% vs SecureVault.